The CLAUDE.md file of riv2025-long-horizon-coding-agent-demo, Anthropic's archived demo repository for AWS re:Invent 2025, records how its autonomous coding agent behaved in the runs for GitHub issues #17 and #22. In those runs the agent wrote the AWS CDK infrastructure code and the backend Lambda handlers simultaneously. It never waited for the CI/CD pipeline to deploy, and it never wired `VITE_API_URL`, the frontend's API address variable, into the frontend. The file's configuration table, dated 2026-02-26, lists the model as `us.anthropic.claude-opus-4-6-v1`.